Two internal MCP servers can sit behind one Claude Platform MCP tunnel (research preview), each with its own hostname. Claude connects to `search.<your-tunnel-domain>` for the server at `http://search-mcp.internal:8080`, and to `docs.<your-tunnel-domain>` for the one at `http://docs-mcp.internal:8080`.

```yaml
gateway:
  config:
    routes:
      search: http://search-mcp.internal:8080
      docs: http://docs-mcp.internal:8080
```

The subdomains come from the keys that the Helm chart's `values.yaml` lists in `gateway.config.routes`.